Priya, a freelance translator, has already found her way to the preferences screen of Claude on her iPhone. She wants to start paying for a plan and is scrolling up and down, unsure which item begins the process.

The place to look on the Settings screen of the Claude app for iOS is a card titled "Get more Claude." It carries an "Upgrade" button, and that button is where subscribing to Claude Pro begins. Tapping "Upgrade" does not finish the sign-up by itself. Priya next taps "Get Pro plan" and then follows the payment instructions to complete the in-app purchase. If she leaves Settings and needs to come back, she opens the side menu and taps the gear, or her initials or photo, at the bottom left.